**Q: I finished the data-sharing lesson in AI Fluency for Scientists and downloaded my file. It was just practice, so can I delete it?**

Hold on to it. In the beta Claude Academy course AI Fluency for Scientists, the "sharing rules" file is the list you had Claude draft and then corrected, with each kind of material marked as share, change first, ask first or don't share. The lesson "Decide what data you can share with AI" tells you to keep that file where you can find it, because you will give it to Claude later in the course. Save it somewhere easy to locate, and make sure anything you were unsure of is marked "ask first".